**No `HEAD` alongside, and never empty**

Suppose a project needs a directory whose name Claude Code might otherwise rename or remove when a sandboxed shell command finishes. Make sure no file or symlink called `HEAD` sits next to that directory when a Claude Code session starts, and keep at least something in it. Those two steps are how you preserve a new `objects` or `refs` folder while Bash sandboxing, which restricts where Claude's commands can write and which hosts they can reach, is turned on.